Risk detection checks in self-hosted Claude Managed Agents are billed to your organization. A review, in which an agent's session is examined for risky behavior, is a call to Claude Haiku 5.5, and that call is made through your inference provider. Running checks therefore adds model usage that your organization pays for.